**Getting the document that a Skill generated**

After Claude builds a spreadsheet, slide deck, PDF or Word document with an Agent Skill in the Messages API, the application still needs a second step to get the file itself. Skills, which are packaged instructions, scripts and resources, write their documents while code execution runs, and the response reports each one by identifier. Downloading the real content must go through the Files API. The value that links the two calls is the `file_id` attribute, which is returned for every file that was created.